`class MyBrowser extends BetaAbstractBrowserToolset20260801` is the shape of a browser toolset driver in the Anthropic TypeScript SDK (beta). Its constructor passes the caller's options to `super` along with `browserState`, a required function that reports the open tabs and the drained state changes. Each tab is reported as `{ tab_id, title, url, active }`. `Backend` stands for whatever reaches the browser, such as a DevTools client or a hosted browser's API.

```ts
export class MyBrowser extends BetaAbstractBrowserToolset20260801 {
  protected backend: Backend;

  constructor(backend: Backend, options: Omit<BetaBrowserToolsetOptions, 'browserState'>) {
    const tabs = () =>
      backend.tabs().map((t) => ({ tab_id: t.id, title: t.title, url: t.url, active: t.active }));
    super({ ...options, browserState: () => ({ tabs: tabs(), state_changes: backend.drainChanges() }) });
    this.backend = backend;
  }
}
```